A parking-garage analytics company prototyped its agent in Python and is now porting the session-creation code to C#, with a Go launcher alongside. The engineer doing the port needs to know what the spot for "which occupancy file belongs to this job" is called in each language.

On Claude Managed Agents, currently in beta, that spot is the session field named `metadata`. It holds file references, like an S3 path or a commit SHA, for a self-hosted sandbox, where Anthropic doesn't mount files. The Python SDK uses the lowercase name:

```python
session = client.beta.sessions.create(
    agent=agent.id,
    environment_id=environment.id,
    metadata={"input_file": "s3://my-bucket/data.csv"},
)
```

In the C# and Go SDKs, the same field is spelled `Metadata`, with a capital M. That spelling applies both where the C# code sets the reference and where the Go launcher reads it after retrieving the session.